**Q: I'm starting on my first Claude Code mod and keep seeing `Box`, `Text` and `Button` in examples. What are these things, and where do they go?**

They are elements. A mod is a Claude Code plugin with a hooks module, and when it draws in the interface it does so from a `ui.render` hook. That hook returns a tree, and elements are the building blocks the tree is made from. Elements include `Box`, `Text`, `Button`, `Code`, `Input`, `Select` and `Svg`.

Each element takes props. To see them, search the mods type declarations for the element's name plus `Props`, such as `ButtonProps`. Keep in mind that apps don't all honor the same props. The VS Code extension, for example, ignores several and draws the element as if you had left them out.